**Q: I'm new to the Claude API's organization endpoints. What can I do with spend limit increase requests?**

There are four operations: list, get, approve and deny. A spend limit is a cap on metered spend for one scope and period. The Increase Requests resource sits under spend limits in the organization section of the Claude API reference, and all four of its endpoints share the base path `/v1/organizations/spend_limit_increase_requests`:

```
GET  /v1/organizations/spend_limit_increase_requests
GET  /v1/organizations/spend_limit_increase_requests/{spend_limit_increase_request_id}
POST /v1/organizations/spend_limit_increase_requests/{spend_limit_increase_request_id}/approve
POST /v1/organizations/spend_limit_increase_requests/{spend_limit_increase_request_id}/deny
```

The two `GET` calls read data: the first lists requests, most recent first, and the second retrieves one request by its ID. The two `POST` calls act on a pending request, one approving it and the other denying it.